The idempotency pattern in `marketplace-considerations.md` (command-development skill, plugin-dev plugin, anthropics/claude-plugins-official) makes a Claude Code slash command safe to run more than once. It looks for the flag file `.claude/operation-completed.flag`. When the file is present, the command prints the completion time stored in it, explains how to re-run, and exits. When it is absent, the command does its work and writes the date into the flag.

```markdown
if [ -f ".claude/operation-completed.flag" ]; then
  ℹ️  Operation already completed

  Completed at: $(cat .claude/operation-completed.flag)

  To re-run:
  1. Remove flag: rm .claude/operation-completed.flag
  2. Run command again

  Otherwise, no action needed.

  Exit.
fi

Performing operation...

[Safe, repeatable operation...]

Marking complete...
echo "$(date)" > .claude/operation-completed.flag
```